`event_start` and `event_delta` are the two preview events in Claude Managed Agents (beta). The first announces an upcoming event's type and `id`, and the second carries incremental text for an `agent.message`. Both exist only on the live stream and are never persisted. Listing a session's event history with `GET /v1/sessions/{session_id}/events` does not return them, and no session thread's event history contains them either.